**Can I limit number ranges or array sizes in Claude structured outputs?**

*I want a rating with `minimum` 1 and `maximum` 5, and a list of at least three tags. Allowed?*

Neither is allowed. Numerical constraints such as `minimum`, `maximum` and `multipleOf` produce a 400 error with details from the Claude API. For arrays, the only supported constraint is `minItems` with a value of 0 or 1, so requiring three tags fails as well. An external `$ref`, like `'$ref': 'http://...'`, belongs to the same rejected group.

If you build schemas through an SDK, look at its helpers: most of them can transform a schema that uses unsupported constraints. JSON outputs and strict tools share these limits, and some rules differ on Claude 5.5 and earlier models.